**Claude Code inside the CI/CD pipeline**

Traditional pipelines run deterministic scripts. Work that calls for judgment, such as triaging a flaky test, writing the changelog or working out why a build broke, waits until a person is free. The CI/CD play of the AI-native SDLC playbook hands those steps to Claude Code, which runs non-interactively as part of a pipeline job.

Two other plays come first: AI in the PR review loop, and hooks as approval gates. The order matters because the gates must exist before automation accelerates anything through them.

The infrastructure has four parts. The CI platform has the claude-code-action installed, or it offers any runner that can call `claude -p`. Model access goes through the API, or through Amazon Bedrock, Microsoft Foundry or Vertex AI where traffic must stay on the organization's cloud agreement. MCP servers front the deployment targets. A sandbox profile for agent jobs holds no standing production credentials.

One principle governs the arrangement: the agent may act up to the production gate and cannot pass it. Branch protection turns its writes into PRs, a production deploy hook blocks the release until a named release manager authorizes it, and per-environment permission tiers set how much it may do on the way. Because each non-interactive run acts under the agent's own identity, the pipeline log keeps the agent's actions apart from those of the engineer who triggered the run.

Progress is tracked with two indicators. The leading one, taken from CI/CD pipeline logs, is the share of pipeline failures triaged without paging a human. The lagging one is the set of DevOps Research and Assessment (DORA) measures, which the CI system and deployment tooling already emit.